Claude Haiku 4.5 is in beta for the computer use tool, which controls a desktop by screenshot, mouse and keyboard, on all eight listed platforms: the Claude API, both Google Cloud offerings, both Microsoft Foundry offerings, both Amazon Bedrock offerings and Claude Platform on AWS. It uses the `computer_20250124` tool version and this beta value, shown for the Python SDK's beta namespace:

```python
betas=["computer-use-2025-01-24"]
```

Claude Opus 4.7, Opus 4.6, Opus 4.5 and Sonnet 4.6, the other beta models, require `computer-use-2025-11-24` instead.